After a fitness app's developer pasted a new secret into the workout-plan backend, every call to `claude-opus-5-6` came back as a 400 `invalid_request_error`. The secret it replaced had needed nothing extra.

The old one was a legacy workspace key. Deploying its replacement on Claude Platform means swapping the key wherever the integration reads it, usually the `ANTHROPIC_API_KEY` environment variable or a secrets manager entry. Her new key is scoped to the organization, so it works in several workspaces, and each Claude API request must also send the `anthropic-workspace-id` header. The Python SDK can set it once per client:

```python
workspace_client = Anthropic(
    default_headers={"anthropic-workspace-id": "wrkspc_01AbCdEfGhJkLmNpQrStUvWx"},
)
```

The ID appears in the **ID** column on the Workspaces page in the Claude Console. A key scoped to one workspace can omit the header, and Admin API requests refuse it.